**Q: Genomics workflows in Claude Science: which ones?**

Four genomics-related use cases appear under the "Analyze" stage of Anthropic's Claude Science product guide. For single-cell RNA-seq, Claude Science covers clustering, marker identification and treatment-response analysis. For genomics pipelines, it runs from FASTQ (the sequencing-read file format) through alignment, QC (quality control) and variant calling. CRISPR screens are covered for both design and analysis. The fourth use case is phylogenetic and evolutionary analysis. The guide introduces all of these as examples of end-to-end pipelines, which Claude Science runs with kernels that persist, agents that QC their own outputs, and branching for alternative approaches.